**One status code, two meanings? 529 with JSON output schemas**

*We run structured outputs on both the Claude API and Amazon Bedrock. Should my dashboard label every pre-run 529 as "service busy"?*

That label fits only some of them. On a request with a JSON output schema, a 529 `overloaded_error` before Claude runs can mean the API is busy compiling schemas, and the response is to retry later. On Amazon Bedrock and on Claude Models on Google Cloud (Google managed), 529 has a second meaning: your organization has used up its share of compile time. Elsewhere, that case is a 429 `rate_limit_error` with the code `schema_compilation_rate_limit_exceeded`. So for your Bedrock traffic, if 529s coincide with sending many different schemas, retry later and also consider sending fewer different ones.